**Reading Word, Excel, and PowerPoint files in Chat (Claude for Government)**

If Claude cannot read a Word, Excel, or PowerPoint file attached in Claude Desktop's Chat or kept in a skill, check the setting that allows sandboxed code for data analysis. In Claude for Government it is called **Advanced file analysis in Chat**, and its default is on. It works only when two other settings, **Shell commands** and **Chat in Claude Desktop**, are on too. One group is unaffected when it is disabled: as of November 10, 2026, members on Claude Desktop 4.29.0 or later whose settings give them Cowork, the feature for longer tasks.